**I went to Organization settings > Models on claude.ai hoping to turn off Haiku, and to disable another model for Cowork only. I can't find either control. Am I looking in the wrong place?**

You're on the right page, but it offers neither. Haiku models have no switch on the Models page, and neither does any model that isn't generally available. The page also can't scope a restriction to a single product, so disabling a model for Cowork alone isn't possible there. For Claude Code outside Cowork, the separate `availableModels` allowlist in managed settings is still followed.